**`sandbox.credentials.awsPairs` and `sandbox.credentials.sigv4`**

These two keys handle AWS credentials in the Claude Code sandbox, which isolates Bash commands from the filesystem and network. `sandbox.credentials.awsPairs` links custom-named AWS key variables into one credential for re-signing. `sandbox.credentials.sigv4` chooses whether streaming, presigned or SigV4A AWS requests fail or pass through. Both can be set only in user settings (`~/.claude/settings.json`) or managed settings.